A product manufactured in China and sold in the EU calls for analysis under CNIPA (China's patent examining body) and EP (European patent) practice rather than a US claim chart. A triage built on the US claim-charting framework can flag the issues a US analysis surfaces, yet infringement and validity calls need review specific to each jurisdiction. Whenever non-US jurisdictions are in scope, Claude is directed to state these limits by `fto-triage`, the freedom-to-operate triage skill in Anthropic's ip-legal plugin.